**Personal environments are kept when an organization disables them**

Nothing is deleted from a member's list of personal environments when a Team or Enterprise Owner switches off **Allow members to create personal environments** for Claude Code cloud sessions. The member has to use a shared or self-hosted environment for new sessions, scheduled tasks, and projects from then on. Someone looking for the Anthropic-hosted environments they own will still find them saved in **Settings > Code**.